**Q: Users of our assistant can install plugins while a conversation is running. As far as I know, a `tool_addition` block can only name something already listed in `tools`. Are we stuck?**

No, naming a declared tool is just one option. With the `inline-tools-2026-09-15` beta header on the Claude Messages API, a `tool_addition` block can carry a tool's full definition instead of a reference, which is called defining the tool by value. Append the block in a `role: "system"` message when the plugin appears. The same approach handles a tool whose schema changes later.

This beta runs on models that support mid-conversation system messages, such as `claude-opus-5-6`. The header is accepted on the Claude API, Claude Platform on AWS, Claude Models on Google Cloud (Anthropic managed) and Microsoft Foundry.